Beatriz, a technical writer who rarely uses a terminal, has started Claude Code to update some project documentation. Now she is looking at the prompt with two questions: which commands does it accept, and how does she get out when she is finished? So far she has simply closed the window. Two session commands, which are commands entered inside Claude Code once it is running, answer both questions. Typing `/help` shows the available commands. Typing `/exit` leaves Claude Code. There is a keyboard alternative for leaving as well: pressing Ctrl+D twice also exits. When Beatriz wants to come back, she runs `claude` from the terminal again to start interactive mode.